**After I create a Claude Managed Agents session with `initial_events`, do I still need a follow-up request to kick it off? Also, my code sometimes builds an empty list. Will that cause trouble?**

No follow-up is needed when the list has something in it. In Claude Managed Agents (beta), `initial_events` is the array of events supplied at session creation, and a non-empty one starts the agent loop within that same call. The session is created directly in the `running` status.

An empty list is treated just as if you had omitted the field. You are then back on the ordinary two-step path: the session gets created, and work begins when you send it a user event. So on the runs where your code produces an empty list, plan to send that event yourself.